When several edits in an application break Claude's earlier reasoning, the number of reasoning turns each one loses sets their order. On Claude API models with preserved thinking, such as Claude Haiku 5.5, changing already-sent content invalidates later `thinking` blocks. Every cause gets a row recording its pattern, code location, traffic class, intent and impact, under this header:

`Pattern | Site (file:line) | Traffic class | Deliberate? | Conversations affected | First-break turn | Reasoning lost (turns)`

A preserved-thinking migration report titles this table "Causes found".